To halt a Claude project for a while, so that its conversation and running cloud threads are interrupted and no new threads, scheduled task runs, or messages go through, click **Pause** under **Project settings > Advanced**. A thread on your own computer keeps going; stop it with the laptop icon in its header, then **Disconnect**. When you're ready, **Resume** is in the same settings spot and on the banner shown in place of the message box, and each paused thread carries on after you message it. Projects are a public beta (Pro, Max, Ultra, Team, Enterprise).